`Gateway login is required by your organization's policy` is a message on Claude Code's **Cloud gateway** sign-in screen. On a device set up for Claude for Government, where Claude Code is in early access, it likely means the `forceLoginGatewayUrl` key is missing from the managed settings or is empty. Add the gateway address to the same managed settings and restart Claude Code:

```json
"forceLoginGatewayUrl": "https://<claude-for-government-host>/gateway-api"
```